# Code review: an hourly Artifact sync

This Python job keeps a local table of Artifacts in step with the Claude Compliance API. `list_page` is the team's own wrapper around `GET /v1/compliance/apps/code/artifacts`.

```python
page = None
while True:
    body = list_page(page=page, updated_at={"gte": last_run, "lt": now})
    if not body["data"]:
        break
    rows.extend(body["data"])
    page = body["next_page"]
last_run = now
```

**The exit condition is wrong.** This endpoint can send a short or empty page while `next_page` is still set. Break when `next_page` is absent, and keep passing the token as `page` without interpreting it, since its format may change without notice.

**The windows touch but do not overlap.** The RFC 3339 filters `gt`, `gte`, `lt` and `lte` on `updated_at` are AND-ed to the tightest bound, so the range itself is valid. They match against an eventually-consistent index, though. An Artifact whose index update lagged its publish can fall between two adjacent windows with no error. Start each window a generous margin before `last_run` and dedupe by `id`.

**Older Artifacts never arrive.** Anything published before `updated_at` was recorded has a null timestamp and matches no time filter. A compliance-complete enumeration has to omit the filter.

**Visibility goes stale.** `read_mode` records who can view an Artifact: `owner`, `users` (a named set), `org` or `public`. Sharing or unsharing a folder, or moving an Artifact or folder, can alter it while `updated_at` stays the same. Only an unfiltered listing shows the current value.

A revised loop, where `margin` is the overlap and `rows` is a dictionary:

```python
page = None
while True:
    body = list_page(page=page, updated_at={"gte": last_run - margin})
    for item in body["data"]:
        rows[item["id"]] = item
    page = body.get("next_page")
    if page is None:
        break
```

Schedule a separate pass with no `updated_at` filter as well.